"IP validation failed" is a log message from the MCP Gateway, the component of MCP Tunnels (private beta) that routes Claude's requests to internal MCP servers. It means the upstream server resolved to an IP address outside the CIDR ranges in `allowed_ips`. Check which IP the hostname resolves to:

```shell
dig +short docs-mcp.internal
```

If that address is legitimate, update `allowed_ips` in the gateway config to include the correct CIDR range.